Versioning an agent just to run a one-off experiment is unnecessary in Claude Managed Agents, which is in beta. When the goal is a single session on a different model, or a single session with an additional tool, the change can travel in the session create request itself. Nothing is written back to the agent, no version is added, and sessions elsewhere that reference the agent see no difference. The mechanism is the `agent` parameter passed as an object whose `type` is `"agent_with_overrides"`.